**Q: We depend on a vendor API that returns enormous responses stuffed with fields we don't care about, and we can't change it. It's swamping Claude's context. What should we reach for?**

Programmatic Tool Calling (PTC) in the Claude API fits this well. It lets Claude write code that calls tools in the code execution environment and trims the results before they hit the context window. PTC is most beneficial with large, metadata-rich datasets that need filtering, parsing or aggregation, and wherever raw tool outputs would otherwise pollute the model's context. Expense records carrying receipt URLs, approval chains and merchant details are a typical case. It also helps with third-party APIs you can't modify directly. Check first that the tools are safe for repeated programmatic execution without human oversight.